While volunteering in Model Context Protocol (MCP) community channels, Ravi runs into two problems on the same morning: one participant is harassing another in a thread, and a bug he is reproducing looks exploitable. He is unsure whether to wait a few days as he would for a design dispute.

Neither should wait. In the escalation matrix of SEP-2148, the MCP Contributor Ladder (a Specification Enhancement Proposal created 2026-01-15, Final status), both issue types have the timeline "Immediate", unlike the 5, 7 or 10 business days given for disagreements. They go to different people. A Code of Conduct violation goes first to a Community Moderator and second to a Core Maintainer. A security issue goes first to a Core Maintainer and second to a Lead Maintainer. Ravi takes the harassment to a Community Moderator and the bug to a Core Maintainer.